Claude's first pass on a company showed Sofia, a buy-side analyst, that margins are widening and one segment is speeding up. She is tempted to write it up as a management success story, but the whole industry might be enjoying the same lift.

In the Analyze phase of a financial analysis in Claude, it helps to request further analysis based on the initial findings. When a segment shows accelerating growth, Sofia can ask Claude whether competitors are experiencing similar trends. When margins are expanding, she can request a comparison to peer margins, which determines whether the change is company-specific or industry-wide.

So before asking for the memo, she sends two more prompts: one checking competitors' growth against the accelerating segment, and one setting the company's margins beside those of its peers.